`is_error: true` marks a `tool_result` block in the Messages API as the report of a failed tool call. The block is otherwise an ordinary `tool_result`, the block that returns a tool call's outcome to Claude, and its `content` is the error message. That message should say what went wrong and what Claude should try next. Reporting a failure this way means one bad tool call doesn't stop the tool-use loop.